The Get Service Account endpoint of the Claude API retrieves a named non-human identity by ID. In its example 200 response, the object's type is `service_account`, its organization role is `admin` and its name is `ci-deploy-bot`. An excerpt shows these values along with a timestamp:

```json
{
  "created_at": "2024-10-30T23:58:27.427722Z",
  "name": "ci-deploy-bot",
  "organization_role": "admin",
  "type": "service_account"
}
```

The `updated_at` field in the same example holds the identical timestamp string.